Authentication for the Usage and Cost Analytics API (beta), `/v1/organizations/analytics/usage` and `/v1/organizations/analytics/cost`, varies with where the Claude organization lives.

| Platform | What authorizes the call |
| --- | --- |
| Claude Console | Admin API key or `org:admin` OAuth token |
| Claude Enterprise | `read:analytics` key |
| Claude Platform on AWS | IAM actions `ListAccountUsage` and `ListAccountCost` |

On Claude Platform on AWS, the scope of a request is regional as well: it includes only the workspaces in the region of the endpoint that was called.